A portfolio manager wants to see how the pessimistic case unfolds year by year, but the workbook lists each assumption on its own row with three scenario columns, so she has to hop down the sheet to piece the story together.

Anthropic's dcf-model skill, part of the financial-services GitHub repository, tells Claude to avoid this layout in a discounted cash flow (DCF) model:

```csv
Assumption,Bear,Base,Bull
Revenue Growth FY1,10%,13%,16%
Revenue Growth FY2,9%,12%,15%
```

Such a vertical arrangement makes it hard to follow how assumptions evolve across years within one scenario and harder to compare scenarios over the full projection period. The skill calls instead for separate Bear, Base and Bull blocks. Inside each block, assumptions run horizontally across the projection years, under a header such as `Assumption,FY1,FY2,FY3,FY4,FY5`, so each scenario reads as a cohesive set.